The Leadfeeder connector for Claude includes eight retrieval tools whose names begin with `get_`. Account details come from `get_account_info`. Buyer personas are covered by `get_buyer_persona` and `get_buyer_personas`. Campaigns have three tools: `get_campaign`, `get_campaign_stats` and `get_campaigns`. Companies have two: `get_companies_by_ids` and `get_company`. All of them appear in the tool list on Leadfeeder's page in the Claude marketplace.